Ahead of a budget discussion, a product director asks two questions about a candidate therapy: which FDA route is suggested, and what kind of study might it need? The research summary produced by the clinical-trial-protocol-skill, in Anthropic's anthropics/life-sciences repository, has a template section for each. FDA Regulatory Pathway gives a recommended pathway, such as 510(k), PMA, De Novo, IND, NDA or BLA. It adds the regulatory basis, meaning the rationale for selecting that pathway, and the key requirements. Study Design Recommendations gives a suggested study type, such as RCT or single-arm, along with a phase recommendation such as Phase 1, 2 or 3. It also offers primary endpoint suggestions based on similar trials and sample size considerations. The template labels the sample size entry as preliminary thoughts, so she should read it that way.